**Condition table: when an unrecorded CA stops certificate revocation on a Claude Enterprise MCP tunnel**

In the check of an MCP tunnel in Claude Enterprise, an Owner compares **Certificates** on the tunnel's page with the engineer's list of expected certificate authority (CA) fingerprints. One exception lets a CA that is missing from the list explain a certificate. It depends on three conditions:

- **A.** There is a reason to expect an additional CA: a replacement failed or is unfinished, a CA was lost, an install that once connected prints nothing or a fingerprint not found under **Certificates**, or you returned to the old CA.
- **B.** A running proxy might still serve that CA.
- **C.** Its fingerprint isn't in your records.

| A | B | C | Result |
| --- | --- | --- | --- |
| True | True | True | The CA, old or new, accounts for one certificate |
| True | True | False | No exception; the recorded fingerprint goes on the list |
| True | False | True | No exception |
| False | Either | Either | No exception |

A rollback shows that the extra CA can be the newer one. After a return to the old CA, a proxy, including one on an added host, might still serve a certificate from the new CA. That new fingerprint is listed if you have it (row two). If you don't, and the proxy is running, row one applies.

In row one, the Owner leaves every certificate on that tunnel unrevoked, contacts the Anthropic account team, and goes through the tokens as usual.

A certificate or token that no cluster or host uses and no Owner recognizes is unknown. Outside row one, the Owner revokes it. Inside row one, an unknown certificate stays in place. In both situations you respond to a compromised MCP tunnel.